**Q: I heard that Claude spread among Slack's product managers from the bottom up, with people copying each other. Is that accurate?**

That matches Jaime DeLanghe's account. Slack's Chief Product Officer told Anthropic that the push to get product managers (PMs) using Claude "was the most self-organized thing you could possibly imagine." One PM got the developer experience lead to help him get set up, then wrote a canvas showing what he did and how he did it. Other PMs copied the format, and teams organized workshops and built their own git repos. Anthropic's article on Slack's human-agent teams draws a lesson from this: encourage write-ups that others can copy, because a short "what I did and how" doc turns one person's setup into a team template or skill.